When a Claude Code login expires, runs out of its allowed time, or is not accepted, Claude Code displays an authentication error that names the next step. Examples are `Claude login not accepted · Run /login, then try again`, `Login reached its time limit · Please run /login` and `Login expired · Please run /login`. Each one points to the same command, `/login`.